**Verifying the integrity of Claude Code on Linux**

Someone who installs Claude Code with apt, dnf, or apk gets signature verification automatically, because those package managers validate against the repository signing key. A Linux user who ran the native installer or fetched the file straight from the `claude-code-releases` bucket cannot inspect a signature on the executable itself, since Linux builds are not individually code-signed. The tool for that case is the GPG signature on the release's `manifest.json`, the file listing SHA256 checksums for every platform binary. That detached signature is published starting with release `2.1.89`.